Marisol runs a small bookkeeping practice and has been using Claude for about a month. Some days the results are excellent and other days they miss, and she suspects the difference lies in how she works with it. She wants structured learning instead of tips picked up at random.

Claude Academy has a collection for this called "Collaborating with AI". It teaches the AI Fluency framework, which is a framework for collaborating with AI safely and effectively. Marisol can open the collection at academy.claude.com/collections/collaborating-with-ai and begin with the resources listed under "Start here". The first of them is "AI Fluency: Framework and foundations".